Paging forward through a Workspace's members on the Claude API means asking for the results that directly follow an object already seen. The List Workspace Members endpoint (`GET /v1/organizations/workspaces/{workspace_id}/members`) does this when it is given that object's ID as a cursor. The ID goes in the optional query parameter `after_id`, and the response then contains the page that begins right after the named object.